**`aws kms get-key-policy` for CMEK troubleshooting**

`aws kms get-key-policy` prints the policy of an AWS KMS key, which is where Anthropic's role must be granted access to a customer-managed encryption key (CMEK):

```bash
aws kms get-key-policy \
  --region <REGION> \
  --key-id <KEY_ARN> \
  --policy-name default
```

Read the output for Anthropic's grant. If access was given through IAM instead of in the key policy itself, CMEK verification fails, and the fix is to put the access in the key policy.